`page.getAnnotations()` is the pdfjs-dist (PDF.js) method that the pdf skill's REFERENCE.md in Anthropic's anthropics/skills repository uses to extract annotations and forms from a PDF. The example awaits the call once per page and logs three properties of every annotation: `annotation.subtype` gives the type, `annotation.contents` gives the content, and `annotation.rect` gives the coordinates.

```javascript
for (let i = 1; i <= pdf.numPages; i++) {
    const page = await pdf.getPage(i);
    const annotations = await page.getAnnotations();

    annotations.forEach(annotation => {
        console.log(`Annotation type: ${annotation.subtype}`);
        console.log(`Content: ${annotation.contents}`);
        console.log(`Coordinates: ${JSON.stringify(annotation.rect)}`);
    });
}
```